**Q: One of my users insists Word hangs "all the time" when she uses Claude. I'd like to believe her, but is there a way to check whether it happened and how frequent it really is?**

On Windows, use Reliability Monitor. It presents app crashes and hangs on a daily timeline, and it serves two purposes when you look into a Claude for M365 problem: confirming that the problem happened, and showing how often it repeats.

Get the time of the problem from her first, then open the tool by pressing Windows+R and running `perfmon /rel`. Find the day she reported and look across other days for repeats. To tell whether a given incident was a crash or a hang, move on to the Application log in Event Viewer.